**Q: A colleague told me that if someone swaps out the `self` entry in a coordinator's agent list outside Terraform, our plan won't flag it. Is that true for `anthropic_beta_agent`?**

Your colleague is right. In the Anthropic Terraform provider, each entry of `multiagent.coordinator.agents` (the agents a coordinator may spawn as session threads) has three optional nested blocks: `advisor`, `agent` and `self`. The `self` block, which allows recursive self-invocation, has no attributes, so it is written empty:

```terraform
multiagent = {
  coordinator = {
    agents = [{ self = {} }]
  }
}
```

When such an entry is replaced with another agent outside Terraform, the plan does not show the change.